**One requirement that rules out the OpenAI SDK route to Claude**

Going through a feature list before choosing how to call Claude can settle the choice of interface early. The OpenAI SDK compatibility layer suits testing and comparing models, yet it omits some capabilities that only a call to the native Claude API can use. If the list includes caching of prompts, the native API is required, since the compatibility layer has no support for prompt caching.